When someone asks Claude for a slide deck, a dashboard or a document, the result opens in a side panel and stays there alongside the chat. The same goes for designs, spreadsheets, whiteboards and animations, where the user's plan includes those kinds. The work can also be reached through a page and link of its own, so teammates can open it and work on it together without leaving Claude. Work that Claude builds and keeps beside the conversation in this way is called an artifact.